**Questions and answers: what the plugin-settings example script does once settings are loaded**

*Where does the script come from?*
It is the final part of the parsing-techniques reference in the plugin-settings skill, one of the skills in Anthropic's plugin-dev toolkit, published in the GitHub repository anthropics/claude-plugins-official. It is a complete bash example for reading a `.claude/plugin-name.local.md` file, the markdown file with YAML frontmatter that a Claude Code plugin uses for configuration. According to the reference, it offers robust handling of settings through defaults, validation and recovery from errors.

*What happens when the plugin is turned off?*
Once the settings have been loaded and validated, the script tests `ENABLED` and leaves immediately with exit status 0 unless the value is `true`:

```bash
# Quick exit if disabled
if [[ "$ENABLED" != "true" ]]; then
  exit 0
fi
```

*Does the script report its configuration?*
Yes, when the plugin is enabled. It prints one line to stderr (the `>&2` redirect) showing the mode and the size limit:

```bash
echo "Configuration loaded: mode=$MODE, max_size=$MAX_SIZE" >&2
```

This line comes after the quick exit, so a disabled plugin never prints it.

*How does the mode setting change behavior?*
A `case` statement branches on `$MODE`. The sample defines three modes, each meant to hold a matching level of validation:

```bash
case "$MODE" in
  strict)
    # Strict validation
    ;;
  standard)
    # Standard validation
    ;;
  lenient)
    # Lenient validation
    ;;
esac
```

*What if the mode is none of the three?*
The sample `case` has only the `strict`, `standard` and `lenient` patterns and no catch-all branch, so any other value matches nothing.